**I lead engineering at a large company and need something on adopting Claude Code at enterprise scale. Has Anthropic published a guide for that?**

Anthropic's enterprise adoption guide is the Scaling agentic coding guide. It is a PDF whose file name reads "Scaling agentic coding across your organization", available at https://resources.anthropic.com/hubfs/Scaling%20agentic%20coding%20across%20your%20organization.pdf.

It is one of four published Anthropic resources whose patterns underlie the Claude Code prompt library, a page of copy-paste prompts. The other three have different jobs: Common workflows gives step-by-step guides for core tasks, Best practices covers prompting patterns and project setup, and "How Anthropic teams use Claude Code" describes real team workflows. For organization-wide adoption, the Scaling guide is the one aimed at your question.